**Q: I figured the description in a skill file is just a label for people browsing, so I wrote "brand stuff". Does it matter?**

It matters a lot, because Claude is the reader. The `description` field in the frontmatter at the top of a custom skill's `SKILL.md` is what Claude reads to decide when to load that skill. It should cover two things: what the skill does and when to use it. "Brand stuff" says neither clearly. A more useful version:

```markdown
description: Apply Acme Corp brand guidelines to presentations and documents, including official colors, fonts, and logo usage.
```

You have room to be specific. The field is a string of up to 1,024 characters, which is the limit set by the Agent Skills specification that skills follow.